Dust, the platform where company teams build and manage AI agents in a shared workspace, is used by teams at companies like Datadog, Vanta and 1Password. Anthropic's customer case study of Dust reports that these teams together had deployed more than 300,000 agents at the time it was written. The figure is a combined count across the teams using the platform.